**What "go" does and does not approve**

Replying "go" takes the suggested defaults, but it does not grant permission for everything. An explicit yes from the user is still required before git history, issues, chat or session transcripts are read, before a calendar event is created, and before any file is written. The defaults come from a look at the repo, after a one-line statement of what will be made and alongside questions asked one by one; known answers can be typed after the command to skip those questions. This is how Champion Kit commands for Claude Code, such as `/champion-kit:hackathon`, behave.